**Briefing: chapter 7 of Anthropic's guide "Scaling agentic coding across your organization"**

Chapter 7 of this Anthropic guide is titled "Beyond the obvious: innovative agentic coding applications." It reflects insights as of August 2025, and it cautions that best practices continue to emerge because agentic coding is evolving rapidly.

*The central claim.* Anthropic argues that agentic coding is a fundamental shift in how software gets built, moving from human-written to human-guided development. The guide calls agentic coding a team's "cognitive multiplier."

*Organizations named.* Brex and Rakuten appear as examples of organizations that were discovering how far Claude Code reaches past basic code generation. In the guide's words, its capabilities extend into "transformative business processes."

*What teams were doing.* As of August 2025, according to the guide, teams were building specialized agents on top of agentic coding platforms such as the Claude Code SDK. The result was domain-specific AI assistants, meaning assistants that understand a particular team's own technical challenges and business requirements.

*The five examples.* The chapter illustrates this kind of agent with five types:

1. Intelligent on-call automation
2. Migration and modernization specialists
3. Continuous documentation engines
4. Performance optimization agents
5. Regulatory compliance agents

These five are offered as a few examples, and the guide follows them by asking readers what types of agents they would build.